Devraj keeps a note on his desktop listing his project's conventions: how files are named, which folders hold tests, and how commit messages should read. He pastes it as the first message whenever he starts working with Claude Code, and on days he forgets, he ends up explaining the rules halfway through.

CLAUDE.md is the feature built for this. It gives Claude persistent instructions and context that load at the start of every Claude Code session. Because the content loads at the start each time, Devraj no longer has to remember to paste it.

He moves the text of his note into CLAUDE.md. From then on, his first message can describe only the task, such as fixing a login bug, while the standing conventions and project background come from CLAUDE.md.